**Some requests to our EFS workspace have no Transcript. Can we get them afterward?**

*We sent traffic before anyone checked whether the Compliance API was on.*

If the Compliance API was off when those requests were sent, they have no Transcript, and your team can't review them later.

For a workspace with Enterprise Frontier Safeguards (EFS, in beta on Claude Platform), check that the Compliance API is on before you send requests, and keep it on. Accepting the EFS terms turns the Compliance API on for your organization, but verify the setting yourself before any traffic starts. To receive Transcripts in your bucket, also select it under the workspace's **Safety Case and Transcript storage** setting.